**The value `2026-10-21` in a request for an RBAC Role**

The date-shaped string `2026-10-21` appears in the sample curl call that fetches an RBAC (role-based access control) Role from the Claude API. It is sent as a request header:

```bash
-H 'anthropic-version: 2026-10-21'
```

A call to Get RBAC Role (`GET /v1/organizations/rbac_roles/{rbac_role_id}`, for Claude Enterprise organizations only) is not required to carry it, because the header, `anthropic-version`, is defined as an optional string for this endpoint.